On the **Permissions** tab of a Linked billing app in the Claude Console, step one of moving a customer off the deprecated `org:billing_attribution` scope takes place. Turn on two things there: `billing:attribution`, found under **Billing**, and **Offline access**. Linked billing is a Claude Platform OAuth beta, and this step needs the Admin role in your Claude organization. The customer doesn't have their own tokens yet at this point. The app also needs a default workspace, and the customer has to approve again.